# Worked Example: From Net Income to Ending Cash

This example applies the cash flow structure in `references/formulas.md`, the formula reference of the 3-statement-model skill (model-builder agent plugin, Anthropic's GitHub repository anthropics/financial-services). All amounts are illustrative.

**Cash from operations (CFO).** Net Income, linked from the income statement, is the starting line.

| Line | Linked from | Amount |
|---|---|---|
| Net Income | Income statement | 100 |
| + D&A (depreciation and amortization) | D&A schedule | 30 |
| + Stock-Based Compensation | Income statement or assumptions | 10 |
| - ΔDTA (change in deferred tax asset) | Net operating loss (NOL) schedule | 5 |
| - ΔAR (accounts receivable) | Working capital schedule | 20 |
| - ΔInventory | Working capital schedule | 15 |
| + ΔAP (accounts payable) | Working capital schedule | 10 |

CFO is 100 + 30 + 10 - 5 - 20 - 15 + 10 = 110. The deferred tax asset rose by 5, and the reference treats such an increase as a use of cash.

**Cash from investing (CFI).** The only line is minus CapEx, linked to the D&A schedule. CapEx of 60 gives CFI of -60.

**Cash from financing (CFF).** Debt Issuance of 40 less Debt Repayment of 25 (both from the debt schedule), plus Equity Issuance of 20 (linked to balance sheet Common Stock/APIC), less Dividends of 15 (from the retained earnings schedule), gives 20.

**Ending Cash.** Net Change in Cash is CFO + CFI + CFF, here 110 - 60 + 20 = 70. Adding Beginning Cash of 200 produces Ending Cash of 270, which links to Cash on the balance sheet.

**Checks.** The Cash Tie-Out, balance sheet Cash minus cash flow Ending Cash, is 270 - 270 = 0. The BS Balance Check (Assets - Liabilities - Equity) and Cash Monthly vs Annual (monthly minus annual Closing Cash) must likewise equal 0.